A user may ask for a manual QA test case in TestDino before the `projectId`, the value that identifies a TestDino project, has come up. For that situation Claude is instructed to call the `health` tool first. The call is tied to a condition: it applies when the `projectId` is not known. This instruction is step one of the preferred flow in testdino-manual-tests, a skill of the TestDino plugin.